An architect at an e-learning marketplace has a customer-managed encryption key (CMEK) registered in her Anthropic organization, with an ID starting `ekey_`. She wants the course-authoring workspace to use it and searches `client.beta.organization.external_keys` for an attach method, finding only `create` and `validate`.

On Claude Platform, the link is set from the workspace side. Attaching a CMEK external key is an ordinary Admin API workspace update that passes the key's ID as `external_key_id`. In the Python SDK (releases from August 26, 2026 on):

```python
client.beta.organization.workspaces.update(
    "<workspace-id>",
    external_key_id="ekey_...",
)
```

The first argument is the workspace's ID. The default client picks up its credential from the environment: an Admin API key in `ANTHROPIC_API_KEY` or an `org:admin` OAuth token in `ANTHROPIC_AUTH_TOKEN`.